Two accountants at the same firm let Claude use their email from Slack. Ravi wants answers posted with few interruptions. Elise likes to proofread everything before the channel reads it.

The personal connector prompt in Claude Tag has a choice for each of them. Personal connectors are tools added to a user's own claude.ai account, and Claude asks before it starts using them in a channel.

Ravi picks **Allow**, which starts the work in auto mode. Claude uses his connectors as the task needs them and checks with him before posting anything that looks sensitive. That check is a screen, not a guarantee.

Elise picks **Allow with review**. Claude starts the work and shows her every result to approve before it posts to the channel.